Kwame builds internal tools for a kitchenware wholesaler. Claude suggests search terms as a numbered list, and he pulls them out with string splitting that he keeps having to patch.

The Claude Cookbook recipe "Retrieval-augmented generation using Pinecone" (February 18, 2024, Python, written for the older claude-2.1 model) has Claude return keywords as a JSON object so they can be parsed easily. Its prompt, built by `create_keyword_prompt`, requests JSON with one property, `"keywords"`, that is a list of strings, and ends with an opening brace. The helper `get_completion` sends it through `client.completions.create`. Parsing is then short:

```python
import json

keyword_json = "{" + get_completion(create_keyword_prompt(USER_QUESTION))
data = json.loads(keyword_json)
keywords_list = data["keywords"]
print(keywords_list)
```

`json.loads` turns the text into a dictionary, and `data["keywords"]` yields the list. The recipe then embeds each keyword with Voyage AI and queries the Pinecone index with it.